Every so often, a nightly PHP script that tags library catalog entries with Claude fails to reach the API. The log only shows that a connection problem occurred, and the developer wants the actual cause.

In the Anthropic PHP SDK, the place to look is the `Anthropic\Core\Exceptions\APIConnectionException`. Calling `getPrevious()` on it shows why a connection failed or timed out, by returning the underlying exception. There may not be one, in which case the method returns `null`, so his logging code should allow for that:

```php
use Anthropic\Messages\Model;

$client = new Client();

try {
    $message = $client->messages->create(
        maxTokens: 1024,
        messages: [['role' => 'user', 'content' => 'Tag this catalog entry']],
        model: Model::CLAUDE_OPUS_5_6,
    );
} catch (\Anthropic\Core\Exceptions\APIConnectionException $e) {
    $cause = $e->getPrevious();
    if ($cause !== null) {
        // log the underlying exception
    }
}
```

With that check in place, the script records the lower-level exception whenever one exists.